**Since upgrading our Claude Code self-hosted runner to 2.1.348, some diffs fail and others show edits nobody made. What happened?**

A breaking change in Claude Code 2.1.348 affects the runner's git reads when there is no workspace trust. Those reads now skip most of a clone's filters, though not plain Git LFS. As a result, diffs can fail or show false edits, and partial clones may need a full fetch.

The same reads became stricter in other ways, also marked as breaking. They fail on a symlinked `.git/index` or `.git/objects` entry. They ask first in three cases: for `git ls-remote`, after a prefix like `timeout`, and on Windows.